**Q: Any SQL requirements before data-context-extractor delivers a skill?**

There are two, both on the skill's Quality Checklist. The data-context-extractor skill belongs to the data plugin in Anthropic's anthropics/knowledge-work-plugins repository and generates company-specific data analysis skills. Before delivering one, Claude is told to verify that it has at least 2-3 sample queries per domain, a domain being a data area such as marketing, finance or product. Claude must also verify that the SQL uses correct dialect syntax for the warehouse. Dialects differ even for simple tasks, as the skill's own exploration queries for listing tables show:

```sql
-- BigQuery: List tables in a dataset
SELECT table_name FROM `project.dataset.INFORMATION_SCHEMA.TABLES`

-- Snowflake: List tables
SHOW TABLES IN SCHEMA my_schema
```